**What happens between sending and answering**

A junior developer at a news agency sends Claude, on Amazon Bedrock, the message "Summarize this long text:" followed by an article. He wants to lower response times, but he first needs to know what Claude does with the message.

Claude processes a request in four steps, in this order:

1. Tokenize the prompt, which breaks it into units called tokens.
2. Create embeddings, a representation for each token.
3. Add context based on the surrounding text.
4. Generate the output text.

This sequence explains why prompt caching suits his goal whenever the same article is sent again. Prompt caching saves the work from the first three steps, so a later request with the same content can reuse it. The cache lives for 5 minutes and offers nothing for an article that is sent only once.